Latest version, fixed version, or a one-off variation: a new Claude Managed Agents session can relate to its pre-created agent in any of these ways. Following the latest version takes only the ID string. Fixing a version takes an object of type `"agent"` with `id` and `version`. Varying the configuration for that session only takes an object of type `"agent_with_overrides"`. Whichever is chosen goes in the required `agent` field, shown here in TypeScript:

```ts
const latest = "agent_abc123";
const pinned = { type: "agent", id: agent.id, version: agent.version };
const varied = { type: "agent_with_overrides", id: agent.id, system: "Answer briefly." };
```